For a positive review, the review-reputation skill in Anthropic's Small Business plugin asks for a reply that is short, specific and clearly written by a person, thanking the customer for the thing they actually mentioned. Its good example reads: "Thanks Dana. Marcus said the crawlspace was a tight one — glad it's running right. Give us a shout when it's time for the fall check. — Ray". The skill warns that an identical "Thanks for the 5 stars!" repeated under review after review signals automation to readers.